A product whose age marking does not match the recipient's age leaves the shopping agent in Anthropic's commerce-agents repository with two permitted moves: omit the product, or display it and say plainly that it is a mismatch. The age marking is one of several practical points found in product attributes, alongside sizing, batteries and noise, which the agent raises when they are relevant to the person receiving the item. This guidance for purchases made on someone else's behalf belongs to the `search-discovery` skill.